**Support thread: "It loaded. Can I boot a spare server on it to be sure?"**

**Question.** I run self-hosted Claude Managed Agents with Docker Compose. With the stack up, I ran this in its Compose directory, after replacing the two file names with my backup and backup key paths:

```bash
docker compose exec -T postgres sh -c 'psql -U "$POSTGRES_USER" -d postgres \
    -c "DROP DATABASE IF EXISTS ${POSTGRES_DB}_restored" -c "CREATE DATABASE ${POSTGRES_DB}_restored"' \
  && age -d -i cma-backup.agekey cma_server-<old-version>.dump.age \
 | docker compose exec -T postgres sh -c 'pg_restore -U "$POSTGRES_USER" -d "${POSTGRES_DB}_restored" --no-owner --exit-on-error'
```

All I saw was `DROP DATABASE` and `CREATE DATABASE`. I never set `$POSTGRES_USER` or `$POSTGRES_DB`. Did it work, and may I start a second server on the `_restored` database to look around?

**Answer.** It worked. Those two lines with no error after them are the output of a successful load, and an error-free load into a second database is the whole pass condition. Had an error appeared, you would fix its cause and rerun the identical command, which drops and recreates the test database first. You were also right to leave the variables alone, because the `postgres` container supplies them, and right to keep the stack running, because the test needs no downtime.

Do not start the spare server. A backup can contain turns that agents had not finished, and a server on that database would execute them again. It would send requests to your inference provider and to your MCP servers. If your deployment uses the Files API, that server could delete your stored files as well. Drop the `_restored` database now that the test is finished.